Holding a custom role with analytics view access in a Claude Enterprise organization lets a person decide which team, time range and products an analysis of Claude usage will cover. Primary Owners, Owners and Admins can make the same decision. This step, setting the scope, is the first one in producing a smart report.